**Q: I just ran my first agent with the Claude Agent SDK and a bunch of different objects came back from the loop. What are they all?**

While the agent loop runs, the Claude Agent SDK yields a stream of messages, and each one has a type that identifies the stage of the loop that produced it. Five core types span the whole lifecycle:

- `SystemMessage`: session lifecycle events, such as the run's session metadata.
- `AssistantMessage`: one content block from a Claude response, such as text or a tool call.
- `UserMessage`: a tool result going back to Claude, or user input streamed mid-loop.
- `StreamEvent`: raw API streaming events, emitted only when partial messages are enabled.
- `ResultMessage`: the end of the loop, with final text, token usage, cost and session ID.

You may also see observability events, which the loop does not depend on.